**I work in Filevine most days and keep switching windows to ask LOIS things. Could I just ask about a matter's documents while I'm in Claude?**

You can, with the LOIS connector for Claude. LOIS is Filevine's legal AI assistant, and its connector lets you ask about the documents in one Filevine matter from inside Claude. The answer you get back is drawn from those documents, and you do not have to open the LOIS console to get it. Note the scope, which is the documents in one matter. There is also a prerequisite: the connector requires a Filevine account with the LOIS product.